Claude Fable 5.2 (`claude-fable-5-2`) applies adaptive thinking to any Messages API request that has no `thinking` field. Adaptive thinking means the model determines when and how much to think. Claude Opus 4.8 has the opposite default: thinking stays off unless the request asks for it. Thinking tokens are billed as output tokens, and `max_tokens` caps thinking and response text together. A workload migrated from Claude Opus 4.8 therefore needs its `max_tokens` value revisited, and a lower `effort` setting wherever less thinking is wanted.